**Q: I'm new to this. What would I actually use the Enterprise Search plugin for day to day?**

The README for Anthropic's Enterprise Search plugin, in the knowledge-work-plugins repository, illustrates three workflows with made-up examples:

```
/enterprise-search:search when did we decide to switch to Postgres?
/enterprise-search:digest --weekly
/enterprise-search:search who knows about our Kubernetes setup?
```

The first finds when a decision was made, drawing on chat channels, email threads and docs. The second is for catching up after time off, and it returns a summary grouped by project with action items flagged and decisions highlighted. The third finds an expert on a topic: Claude names the go-to people based on message history and doc authorship, and links the main runbook.